About $0.12 USD on a session of 5 bug reports was the 1-hour prompt cache's only win on Claude Fable 5.2, and it took a 45-minute pause ahead of every turn. With a 6-minute pause before each turn, or with 10% of turns paused, refreshing the 5-minute cache came out about 4.5% to 19% cheaper. Reads at 0.025x the input price make each refresh inexpensive. For Claude Fable 5.1 and Claude Fable 5.2, use keep-alive requests on the 5-minute cache for pauses of minutes, and the 1-hour duration when pauses near an hour and few pass it.